A tunnel in the Claude API's Tunnels API (research preview) holds at most two non-archived CA certificates. The limit counts only certificates that have not been archived, which are the ones whose `archived_at` field is null and which are still in the trusted set. Certificates are added to a tunnel with Create Tunnel Certificate, `POST /v1/tunnels/{tunnel_id}/certificates`.